**The `refresh_token` grant in Managed Agents vaults**

The `refresh_token` grant is the standard OAuth 2.0 mechanism that Claude Managed Agents uses to auto-refresh vault credentials of type `mcp_oauth`. A vault is the credential store that Anthropic manages on your behalf, and `mcp_oauth` is one of its two credential types for MCP (Model Context Protocol) servers, the other being `static_bearer`. The token is injected automatically when the agent connects to the server named by the credential's `mcp_server_url`.